To make new maps, layers, features, forms, tables, table rows or bookmarks in GIS Cloud, Claude has `create_map`, `create_layer`, `create_feature`, `create_form`, `create_table`, `create_table_row` and `create_bookmark`. Changes to existing items go through `add_table_columns`, `bind_form_to_layer` and `bulk_update_features`. All ten belong to the tool set of the GIS Cloud MCP server, published with the GIS Cloud plugin in the Claude marketplace, where GIS Cloud states that each write is subject to user approval.